**`/claude-api` in Claude Code**

`/claude-api` is a skill bundled with Claude Code that loads Claude API and Managed Agents reference material for your project's language. It accepts an optional subcommand, chosen from twelve: `migrate`, `upgrade`, `api-version`, `managed-agents-onboard`, `managed-agents-secure`, `prompt-audit`, `harness-audit`, `cost-optimize`, `latency-optimize`, `build-eval`, `hillclimb`, and `preserved-thinking-migration`.

```
/claude-api cost-optimize
```